"Manual, not scheduled" is the cadence that the Claude for Manufacturing `onboarding` skill records for a file dragged into the conversation. Such a file is a valid first-run source, whether it arrives in Step 2 or Step 3, and its identity is confirmed one at a time like any other file. Claude is told to say plainly what the label means: scheduled skills such as `morning-plant-pulse` need a scheduled export or a live connector, and the export request specification is the path from manual to scheduled.